**Q: I'm reading through the Claude for Manufacturing skills and they keep saying "the ERP" without naming one. Which system do they mean?**

They mean whichever of two systems is live for your plant: Oracle NetSuite or Infor M3. Claude for Manufacturing, a plugin in the anthropics/claude-plugins-official GitHub repository, sets this definition once in a file shared across all of its skills, `shared/erp-connectors.md`. That file states that a plant runs one of the two.

To see which one applies, look at the plant's profile. Its `### Systems` line names the ERP. The shared file points to `../skills/onboarding/reference/config-profile.md` for that profile, and the plugin's `onboarding` skill is the one that asks which ERP you use during setup.